The content-strategy skill in Anthropic's Small Business plugin (GitHub repository anthropics/knowledge-work-plugins) ends its workflow with revision and a handoff. After showing the owner the 30-day content brief, which ranks what to push, what to hold and what offers to consider, Claude is told to iterate on it if needed. Once the owner approves, the skill has Claude return the final brief as structured JSON, ready for downstream tools.